Because the text of a clinical note is untrusted, the agents that read it in Anthropic's healthcare plugin get no tools at all. Each note is handled by its own `note-extract-worker`, which reports only what it found in the text and performs no checks; those happen later, during validation. The result is one record per note, held to the schema. The workflow behind this arrangement is `extract-batch.js`, part of the clinical-note-extract skill in the anthropics/healthcare repository.